**Code review: replacing a `curl` and `jq` script with the `ant` CLI**

*Change under review:* a shell script that called the Claude API with `curl` and hand-written JSON now uses `ant`, the API's command-line tool. The new call is:

```bash
ant messages create \
  --model claude-opus-5-6 \
  --max-tokens 1024 \
  --message '{role: user, content: "Hello, Claude"}'
```

**Request body: approved.** Typed flags replace the JSON string. If the body grows, `ant` also accepts YAML on stdin.

**Output handling: change requested.** The command prints the whole API object, with `model`, `id`, `type`, `role`, `content`, `stop_reason` and `usage`, and the script still pipes that into `jq` to get one field. The dependency can go, because `ant` selects response fields itself through its `--transform` query, based on GJSON.

**Prompt file: change requested.** Later in the script, a file is read into a variable and spliced into the request. An `@path` reference does this natively by inlining a file's contents into a string field.

**Paging loop: remove.** The loop that walks a list endpoint page by page is redundant, as `ant` paginates list endpoints automatically.

**Authentication: question.** The setup notes say to run `ant auth login`, which needs a browser for its OAuth flow, yet the build host has none. Please state which option applies there. The CLI supports sign-in on hosts without a browser, Workload Identity Federation, an API key, and Google Cloud credentials for Claude Models on Google Cloud (Anthropic managed).